Someone who wants to build a website, or manage one, by talking through the work in ordinary language can find a tool for that in the Claude plugin marketplace. The division of labor is that the person supplies a plain-language description of what they want, while an AI website builder takes on the design and the implementation. That builder is Flint's, and the plugin that gives conversational access to it is named Flint.